**The Stripe Plugin for Claude: Purpose and Scope**

The Stripe plugin appears in the Claude plugin marketplace on claude.com. It connects Claude to Stripe's MCP server, and that connection enables AI-assisted development of payment integrations.

The marketplace listing opens with a broad description of what the plugin is for. It names four activities: accepting payments and managing a business with Stripe; building and debugging integrations with help from the Docs; setting up hosting, domains and databases; and incorporating a company with Stripe Atlas.

For developers, the plugin supplies best-practices guidance in four areas of implementation:

- checkout flows
- subscriptions
- webhooks
- Connect platforms

Across these areas the plugin helps a developer avoid deprecated APIs and follow the patterns that Stripe recommends.

Three key features stand out in the listing. The first is error explanation, which comes with code examples written in the developer's own programming language. The second is a set of test card references, organized by scenario. The third is guidance on modern Stripe APIs, with CheckoutSessions, PaymentIntents and the Billing APIs named as examples. The guidance on modern APIs matches the aim of avoiding deprecated ones, while the error explanations and test cards bear on the work of building and debugging an integration.